**Q: I'm updating an older integration and I suspect my model strings are stale. What exactly should go in the `model` field for the current Claude models?**

These are the current models in Anthropic's four tiers, with the ID to pass as the `model` parameter in a Claude API call:

- Claude Fable 5.1: `claude-fable-5-1`
- Claude Opus 5: `claude-opus-5`
- Claude Sonnet 5: `claude-sonnet-5`
- Claude Haiku 4.5: `claude-haiku-4-5`

The version numbers differ between tiers, so don't assume a shared suffix. Haiku is at 4.5, Sonnet and Opus are at 5, and Fable is at 5.1. The dot in a version number appears as a hyphen in these IDs, which is why Claude Haiku 4.5 is written `claude-haiku-4-5`.